A nightly sync job at a tutoring startup began failing on one profile ID that had worked the day before. Lucía, the developer on call, can't tell whether the ID is mistyped in her database or whether the profile is gone.

The Compliance API activity feed can show whether a deletion took place. When a user profile is deleted, the feed records a `platform_user_profile_deleted` activity:

```http
GET /v1/compliance/activities?activity_types[]=platform_user_profile_deleted
```

The activity's `user_profile_id` field is a string holding the tagged ID of the deleted profile. Lucía compares it with the ID in her job's error log. On a match, the `actor` field identifies who performed the deletion, and the optional `created_at` gives the time. Before concluding that there is no match, she should page until `has_more` is `false`, since short pages can precede further results.